Token audience validation is a MUST in the MCP spec, as Anthropic's `build-mcp-server` skill points out. Confirming that a bearer token is valid is not enough; the server has to confirm that the token was minted for this server, using the RFC 8707 audience. A token issued for `api.other-service.com` must be rejected even if its signature checks out. Token passthrough, meaning accepting a token and then forwarding it upstream, is explicitly forbidden. A server that needs to call another service exchanges the token or uses its own credentials.